One read of a big file, or one command that prints verbose output, can cost a Claude Agent SDK agent thousands of tokens in a single pass through the loop. That output is not cleared when the next turn begins. It sits alongside the conversation history, tool inputs, tool definitions and system prompt, all of which pile up over the session. The total of this information available to Claude is called the context window, and it fills much further in a long, tool-heavy session than in a brief one.